A retry doesn't always start at once after you approve an action blocked by Claude Code's auto mode classifier. Claude carries on by itself, and may run the action again, only when it was idle at the moment the permissions dialog opened. In any other case it needs a message from you after it finishes, and an absent retry calls for a message that names the action. These outcomes follow from pressing `r` and then `Esc` on the terminal's **Recently blocked** tab in `/permissions`.